**Editing the link before passing it on**

Noor, a penetration tester, is probing a travel agency's assistant. It gave her a link for connecting a loyalty account, and the link's query string tells the page which customer to expect. She changes that value, sends the link to a test victim, and the identity check passes.

The link is a URL mode elicitation in the Model Context Protocol (MCP), where a server sends the user to an external URL such as `https://mcp.example.com/connect?...`. Her finding is a violation of the 2026-07-28 MCP specification. In all implementations, the server MUST ensure that the mechanism to determine the user's identity is resilient to attacks where an attacker can modify the elicitation URL.

The rule covers session-cookie checks and the alternatives used by servers that are not accessible via the web. Her report asks the agency to redesign the check so that an altered URL cannot defeat it.